Python code that needs an Anthropic organization's usage or cost figures has an SDK route through the beta Usage and Cost Analytics API. The older reports, `GET /v1/organizations/usage_report/messages` and `GET /v1/organizations/cost_report`, are legacy but still supported, and they require raw HTTP because the SDKs omit them. The newer analytics are read by calling `list` on `client.beta.organization.analytics.usage` for usage, or `list` on `client.beta.organization.analytics.cost` for cost.